**Our acquisition closed last month and I keep getting asked what's left on the deal. Does Anthropic's legal plugin set have anything for the period after closing?**

Yes. The corporate-legal (Corporate Counsel) plugin in Anthropic's GitHub repository anthropics/claude-for-legal includes a skill called integration-management, a tracker for post-closing M&A integration. It gives you four things: a phased workplan, consent tracking, contract assignment at scale, and weekly status reports. The skill's description says to use it when someone mentions "integration", "post-close", "post-closing", "consents outstanding", "contract assignment", "integration status", or "what's left on the deal", so your question is nearly one of its listed triggers. As with everything from the corporate-legal plugin, its outputs are drafts for attorney review, not legal conclusions.